To retrieve a Workspace using a Google Cloud access token, set `ANTHROPIC_GOOGLE_CLOUD_PROJECT` to your project and `WORKSPACE_ID` to the Workspace's ID, then run:

```bash
curl https://claude.googleapis.com/v1/projects/$ANTHROPIC_GOOGLE_CLOUD_PROJECT/locations/global/claudeOrganization/invoke/v1/organizations/workspaces/$WORKSPACE_ID \
    -H 'anthropic-version: 2026-10-21' \
    -H "Authorization: Bearer $(gcloud auth application-default print-access-token)"
```

The shell runs the `gcloud` command first and inserts the token it prints into the `Authorization` header after `Bearer`. This request is the Google Cloud (Anthropic managed) form of the Claude API's Get Workspace endpoint.